`error.details.error_code` is the response-body field that identifies errors specific to Set Up Slack Channel (`POST /v1/organizations/claude_tag/slack_channels`), a beta endpoint of the Claude Tag API. Its values include `slack_channel_set_up_settings_refused` (HTTP 400), `environment_not_found` (HTTP 404) and `slack_channel_set_up_settings_conflict` (HTTP 409). These codes are not the full set of possible failures, since the endpoint can also return the Claude API's general HTTP errors.